After Nadia made her launch script stricter, it began quitting on a harmless lookup that found nothing. Her quick remedy was to add `|| true` to every line, and now some sessions wait for workers that never appear.

Nadia maintains a shell `spawn-runner` hook, run by the orchestrator to start runners on demand in Claude Code self-hosted environments (public beta on Team and Enterprise plans). With `set -e`, the hook stops at the first command that returns non-zero. If the hook acts on such a command's result, that command belongs in the condition of an `if`. If it ignores the result, `|| true` is right. The command that submits the workload must never be followed by `|| true`: the hook would exit 0 even when her platform refuses the submit, for example over quota, and the session would wait for a runner that was never started.